Giving Claude the ability to request shell commands from a Go, Java, C# or PHP program means declaring the Claude API's Anthropic-defined bash tool through an SDK type. PHP code writes `tools: [new \Anthropic\Messages\ToolBash20250124()]`. C# code sets `Tools = [new ToolBash20250124()]`, taking the class from `Anthropic.Models.Messages`. Java code calls `.addTool(ToolBash20250124.builder().build())`, where the class comes from `com.anthropic.models.messages`. Go code wraps a parameter struct in a union: `anthropic.ToolUnionParam{OfBashTool20250124: &anthropic.ToolBash20250124Param{}}`. The `20250124` in these names matches the tool's `type`, `bash_20250124`.